To have a slash command available in every project in Claude Code, a user saves its Markdown file under `~/.claude/commands/`. This fits an individual's own workflows and utilities that are useful across projects. A "(user)" label next to an entry in `/help` identifies a command stored there. The command-development skill of Anthropic's plugin-dev plugin names this category personal commands.